Selling a car-wash franchise handbook assistant means meeting franchise groups wherever they already buy cloud services. Noor, the developer, worries that showing the handbook paragraph behind each answer will work only for customers who call Anthropic directly.

The paragraph display is built on citations, the feature that makes Claude's response include the exact document passages supporting its claims. Citations reach beyond the first-party Claude API. The Messages API also offers them, on all models, on these platforms:

- Microsoft Foundry
- Claude Platform on AWS
- Amazon Bedrock
- Amazon Bedrock (bedrock-runtime)
- Claude Models on Google Cloud (Anthropic managed)
- Claude Models on Google Cloud (Google managed)

Noor sends the handbook as a `document` content block with citations enabled and displays the returned `cited_text`. She keeps the assistant on the Messages API, since Claude Managed Agents does not offer citations.